Some agent workloads call for more thorough work from Claude, and others call for fewer tokens spent. The Claude API lets a request choose its position between those two goals through a key inside `output_config`, on models that support it:

```
output_config: {effort: ...}
```

The ellipsis stands for the chosen value. This control over thoroughness versus token efficiency is the effort parameter.